Only one tool appears under allowed tools for the command that starts a Ralph loop in Claude Code: a Bash call to the setup script that initializes the loop. Nothing else is named in that list. The same settings block also sets `hide-from-slash-command-tool` to `"true"`.

```yaml
allowed-tools: ["Bash(${CLAUDE_PLUGIN_ROOT}/scripts/setup-ralph-loop.sh:*)"]
hide-from-slash-command-tool: "true"
```

Both lines come from the frontmatter at the head of `plugins/ralph-loop/commands/ralph-loop.md`, the file defining the Ralph Loop plugin's `/ralph-loop` command.